Beyond its main outcome, a rheumatology study will track four more measures. The research manager wants to know how each is analyzed and what to do about running so many tests.

These are secondary endpoints, and the clinical-trial-protocol skill in Anthropic's anthropics/healthcare repository covers 2 to 5 of them in protocol subsection 9.4.3. Each one gets a name, definition and scale, and is analyzed in the Intent-to-Treat (ITT) population, meaning all randomized participants. The method is ANCOVA, logistic regression or Cox regression, as for primary endpoints. The treatment effect is given as a mean difference, odds ratio or hazard ratio with a 95% confidence interval and p-value, presented in a table and figure.

For multiple testing, the protocol states one multiplicity strategy: hierarchical testing in a specified order, no adjustment (which makes the analyses exploratory), or Bonferroni/Holm adjustment.